`events:` is a Go statement label placed directly above the `for stream.Next()` loop that reads a Claude Managed Agents session stream with the Go SDK's beta API. It lets `break events`, written inside the event type switch, end the entire loop. The name is the developer's choice, so another label such as `tail:` works the same way.

```go
events:
for stream.Next() {
    switch stream.Current().AsAny().(type) {
    case anthropic.BetaManagedAgentsSessionStatusTerminatedEvent:
        break events
    }
}
```